**Worked example: three ways to send meeting notes to Claude in Python**

A developer wants `claude-opus-5-6` to summarize meeting notes through the Claude Messages API. The notes arrive as .docx and .md files.

The first file is a text-only .docx, a format that the `document` content block doesn't support (.xlsx is another). The developer converts it to `notes.txt` and places the content in a `text` block with the instruction:

```python
import anthropic

client = anthropic.Anthropic()

with open("notes.txt") as f:
    text_content = f.read()

response = client.messages.create(
    model="claude-opus-5-6",
    max_tokens=1024,
    messages=[{"role": "user", "content": [{
        "type": "text",
        "text": f"Here's the document content:\n\n{text_content}\n\nPlease summarize this document.",
    }]}],
)
```

The second file is Markdown, which is already plain text, as a .csv file would be. It could be inlined the same way. The developer expects to reuse it, so it goes to the Files API with an explicit `text/plain` content type, and the `id` from the upload response becomes the `file_id` of a `document` block:

```python
uploaded = client.files.upload(
    file=("notes.md", open("notes.md", "rb"), "text/plain"),
)

response = client.messages.create(
    model="claude-opus-5-6",
    max_tokens=1024,
    messages=[{"role": "user", "content": [
        {"type": "text", "text": "Please summarize this document for me."},
        {"type": "document", "source": {"type": "file", "file_id": uploaded.id}},
    ]}],
)
```

The third file is a .docx with embedded whiteboard photos. Here the developer exports it to PDF before sending it. Claude's PDF support includes image parsing, and the PDF version allows citations from the document.